**Does the Common Room connector for Claude only work with accounts I already have? I assumed it couldn't help with finding new companies.**

That assumption is mistaken. Common Room's listing in the Claude marketplace says the connector can build prospect lists of net-new companies, meaning companies that are new to you as prospects. It names four criteria for building such a list: industry, size, tech stack and location. A seller opening a new territory could therefore ask Claude for a prospect list of companies in a given location, while someone selling to users of a certain technology could ask for a list based on tech stack. This prospecting sits alongside the connector's research on accounts and contacts.